A developer maintaining a recipe-scaling assistant decides that his agent no longer needs to consult a second model. He updates the agent's configuration with that setting simply omitted, yet consultations keep showing up in new sessions.

In Claude Managed Agents (beta), the consulted model is the `advisor` member of the agent's `multiagent` block. On an agent that already has the `multiagent_20261001` type, an update that leaves `advisor` out keeps the advisor. Removal has to be explicit, so the update carries this value for `multiagent`:

```json
{"type": "multiagent_20261001", "advisor": {"type": "disabled"}}
```

He should check the agent's current type first. This block is correct only for agents already on `multiagent_20261001`. On an agent with the older `coordinator` type, it would change the type and replace the whole block, dropping the `agents` list.